**Mid-conversation system messages in Claude Code**

Mid-conversation system messages are `role: "system"` entries inside the `messages` array, which Claude Code uses for some reminder and attachment text. They need no beta header and are sent for Claude Opus 4.8, models released after it, and model IDs Claude Code does not recognize. An upstream behind an LLM gateway that rejects them returns a `400` such as `Unexpected role "system"`, and Claude Code retries without system messages. For a gateway alias of a model released before Claude Opus 4.8, adding a `modelOverrides` entry to the settings you distribute stops them.